`inferenceIdpOidc.resource`, a setting for third-party (3P) deployments of Claude Desktop, began accepting more than web addresses in v2.9939.2 (2026-09-24). It also takes an identifier with a scheme of its own, such as an AD FS relying-party identifier (`urn:…`), and the app sends that value exactly as written. The same change applied to `inferenceGatewayOidc.resource` in existing gateway configurations. URLs and values without a scheme kept their earlier behavior.